**Q: What does the Anthropic Terraform provider do with `aws_account_id`, and when would I write `unchecked` there?**

A: `aws_account_id` is the ID of the AWS account to manage, and it is required when `platform` is `aws` (Claude Platform on AWS) or `bedrock` (Amazon Bedrock). The provider stops if your credentials belong to another account. The value `unchecked` skips that check. On `aws`, authenticating with an API key requires `unchecked`. Skipping the check has a cost on Bedrock: with `aws_account_id = "unchecked"`, the provider can't tell whether a resource belongs to another AWS account.